**Q: As far as I can tell, Brand DNA in the QuickDesign CLI only grabs visual stuff like a site's palette and logo. Have I got that right?**

That covers only part of it. The Brand DNA feature of @quickdesign/cli works at two levels. It can scrape a website's visual elements, namely its colors, fonts and logo. It can also run the full Brand DNA extraction, which the README describes as Claude-streamed and which covers the brand's voice, audience and offer.

To run the Claude-streamed extraction, pass the website's URL to `quickdesign brand dna`:

```bash
quickdesign brand dna https://kizik.com
```

The Kizik address is the example from the README's quickstart, and you would put the site you want analyzed in its place.